The product manager for a grant-application coach asks for a task list: what does leaving Claude Opus 5.6 for Claude Fable 5.2 involve, and in what order?

Four items are specific to Claude Opus 5.6 and get planned first:

1. Model switches: Claude Fable 5.2 can't read Claude Opus 5.6's thinking blocks (its saved reasoning), and the API drops them without an error.
2. Fallback models: `claude-opus-5-5` must be replaced with a permitted fallback target of Claude Fable 5.2.
3. Structured outputs: schema limits are lower, such as 20 strict tools instead of 256.
4. Prefix checks, which detect edits to earlier turns: code that passes on Claude Opus 5.6 needs no new test.

The list then continues with the Claude Opus 5.5 migration steps, with `claude-opus-5-6` as the ID being replaced. Claude Opus 5.6 has the same prices, rate limits and default effort as Claude Opus 5.5.